Marta runs a small landscaping business and keeps all her client mail in Zoho Mail. She would like to type a plain request to an AI assistant and have it work with her mailbox, without clicking through the mail screens herself.

The Zoho Mail MCP Server is built for this purpose. Its listing in the Claude marketplace on claude.com, titled Zoho Mail, says that it "lets AI assistants access and manage emails using natural language." The listing also calls it the Zoho Mail MCP connector and says that it enables assistants to interact with email and mailbox data.

To get it, Marta opens https://claude.com/marketplace/plugins/zohomail and selects "Add to Claude", a link that opens in a new tab.